At the end of each hour-long session, Fatima's reporting job asks the agent for its context figures and records the input and output token numbers as the session's total. The totals look far too small for the amount of work done.

She is reading `apiUsage` from the TypeScript Agent SDK's `getContextUsage()` response, and that field holds the usage from the latest API response only. It is not a running total for the session, so it shouldn't be logged as one. The object contains `input_tokens`, `output_tokens`, `cache_creation_input_tokens` and `cache_read_input_tokens`, or the whole field is `null`, which her code needs to handle. Fatima can keep it under a label such as "latest response".

```typescript
// q is the Query object that query() returned
const { apiUsage } = await q.getContextUsage();
if (apiUsage !== null) {
  console.log("latest response", apiUsage.input_tokens, apiUsage.output_tokens);
}
```